**I asked a model to "write me an authentication skill" and got mush. What went wrong?**

The model had nothing to draw on except its general training knowledge. That is a common pitfall when creating an Agent Skill (instructions in a `SKILL.md` file that an agent loads when the skill activates): asking an LLM to generate one without supplying any domain-specific context. You get back vague procedures along the lines of "handle errors appropriately" or "follow best practices for authentication." Those lines read fine and tell the agent very little. A skill earns its value from specifics, meaning the particular API patterns, the edge cases and the conventions of your project. Give the model that material as input before you ask it to draft the skill.